**Could someone show a complete Python call for Claude Sonnet 4.6 with a fixed thinking budget and thinking between tool calls, plus how to read what comes back?**

In Anthropic's Python SDK, use `client.beta.messages.create` and put the interleaved thinking beta header in `betas`. The budget comes from manual extended thinking (`type: enabled`). Here `calculator_tool` stands for your own tool definition. Branch on `block.type`, because each block type has different fields.

```python
import anthropic

client = anthropic.Anthropic()

response = client.beta.messages.create(
    model="claude-sonnet-4-6",
    max_tokens=16000,
    thinking={"type": "enabled", "budget_tokens": 10000},
    tools=[calculator_tool],
    messages=[{"role": "user", "content": "What do 80 units at $35 each bring in?"}],
    betas=["interleaved-thinking-2025-05-14"],
)

for block in response.content:
    match block.type:
        case "thinking":
            print(block.thinking)
        case "tool_use":
            print(block.name, block.input)
        case "text":
            print(block.text)
```

The header is deprecated on Claude Sonnet 4.6. Adaptive thinking is also available on that model and interleaves automatically.